An analyst at a wholesale florist wants her order-summary agent to run on its own on weekday mornings, and she also wants to see from Terraform when it last ran and when it runs next.

The `schedule` block of the `anthropic_beta_deployment` resource, in the Anthropic Terraform provider, covers both wishes. A schedule is optional for a deployment, but when `schedule` is present it requires a `cron` attribute. Inside `schedule.cron` she sets two values, `expression` and `timezone`:

```terraform
schedule = {
  cron = {
    expression = "0 9 * * 1-5"
    timezone   = "America/Los_Angeles"
  }
}
```

Two further attributes of `schedule.cron` are read-only: `last_run_at`, the time the most recent scheduled run started, and `upcoming_runs_at`, a list of upcoming occurrences. She reads those rather than setting them.